# Case Study: Sorting a Tutoring App's Prompt Inputs for Claude API Prompt Caching

A language-tutoring app wants prompt caching on its Claude API calls. Caching matches the prompt's prefix up to a breakpoint (a `cache_control` marker), so the position of each input determines what can be reused.

The work starts with an inventory. The developer finds every place where `system`, `tools` and `messages` are built and records each input that flows into them. Five turn up, and each is assigned one of four stability classes.

| Input | Class | Position |
|---|---|---|
| Teaching rules | Never changes | Early, before any breakpoint |
| Tool definitions | Never changes | Early, before any breakpoint |
| Lesson plan chosen for this session | Per session | After the global prefix, cached per session |
| Current exercise score | Per turn | At the end, after the last breakpoint |
| Request UUID and clock time | Per request | Eliminated, or at the very end |

Here the "global prefix" is the unchanging content that all sessions share.

Next, the developer compares this table with the prompt that the app really sends. Stable content has to come physically ahead of volatile content, in the sequence never, per session, per turn, per request. One row is out of place: the app writes the UUID and clock time into the first line of the system prompt. That makes the teaching rules, the lesson plan and the conversation uncacheable, whatever markers are added later.

The UUID serves no purpose in the prompt and is deleted. The clock time is needed for scheduling practice, so it moves to the very end.